An application written in Go, Java, PHP, Ruby, C#, Python, or TypeScript can send Claude Messages API requests through an official general-purpose client, and a beta client exists for Rust. The same packages also work with Claude Managed Agents (agents run in Anthropic's managed infrastructure) and handle most, though not all, of the Admin API. Anthropic calls these packages its client SDKs.